**Worked example: a tutoring session with a cached system prompt (PHP, Claude Opus 5.6)**

A tutoring app sends the same long course guide with every request, and its students work in long sessions. The developer wants the guide cached for an hour and wants to display Claude's reasoning. Using the Anthropic PHP SDK, the guide becomes a text block in `system:`, and since it is the last block, it carries the prompt caching marker with `'ttl' => '1h'`.

```php
$message = $client->messages->create(
    model: 'claude-opus-5-6',
    maxTokens: 16000,
    thinking: ['type' => 'adaptive', 'display' => 'summarized'],
    system: [
        ['type' => 'text', 'text' => $courseGuide,
         'cacheControl' => ['type' => 'ephemeral', 'ttl' => '1h']],
    ],
    messages: [['role' => 'user', 'content' => 'Explain long division']],
);

foreach ($message->content as $block) {
    if ($block->type === 'thinking') {
        echo $block->thinking;
    } elseif ($block->type === 'text') {
        echo $block->text;
    }
}

echo $message->usage->cacheCreationInputTokens;
echo $message->usage->cacheReadInputTokens;
```

The loop finds reasoning blocks by comparing the `type` string. Testing `$block instanceof ThinkingBlock` (class `Anthropic\Messages\ThinkingBlock`) is the alternative, and it gives PHPStan a narrowed type.

The last two lines print the usage fields that confirm whether caching is working. Had the developer preferred automatic placement, a top-level `cacheControl:` argument on `messages->create(...)` would mark the last cacheable block.

For follow-up questions, the app passes thinking blocks back as part of the conversation. Each one has an opaque `$block->signature` string, which the app returns unchanged, character for character.